**A system message that goes unheeded**

Suppose an application sends tool results to Claude Opus 5.6, follows them with a system message, and finds that the model does not act on that message. Anthropic lists this situation among the behaviors to watch for with this model. The remedy concerns how the message starts: open the system message with an introductory line.